**`BaseModel` in the Anthropic Python SDK codebase**

`BaseModel` from `anthropic._models` is the type used for structured data throughout Anthropic's Python SDK, according to the CLAUDE.md contributor guide in anthropics/anthropic-sdk-python. The rule covers internal-only records too, and contributors are told not to use `@dataclass`. The guide also notes that `construct()` skips validation. A contributor who needs to hold unvalidated data should call `BaseModel.construct()` and should not write a lenient copy of the model for that purpose.